Kindora is an AI-powered grant prospecting platform for nonprofits, co-founded by Justin Steele and built with Claude. Prospecting here means working out which funders an organization should approach. Kindora evaluates funder fit the way a program officer on the funder's side would, and it filters thousands of potential matches down to the few worth pursuing. Its intended users are small and mid-sized nonprofits that can't afford enterprise prospecting tools or the staff needed to run them.